**Can I delete by filename?** There's a `draft.csv` that I uploaded for a Claude Managed Agents experiment, and I'd like it gone. I only remember what it was called.

The delete operation in the Files API takes the file's ID, so you need that identifier. One place to look is the list operation: a `GET /v1/files` request without the `scope_id` filter returns all files uploaded to your account. Once you have the ID, there are two equivalent ways to remove the file.

With the TypeScript SDK, where the method sits in the beta namespace:

```ts
await client.beta.files.delete(id);
```

With plain HTTP:

```
DELETE /v1/files/{id}
```

That path is the same one used for metadata lookups. `GET` on `/v1/files/{id}` reads the metadata, and `DELETE` removes the file.